Fan-out, meaning N Claude API requests built on one shared prompt prefix, benefits from prompt caching only when it is staged. Send a single request first. Wait for its first streamed token, which is the point at which its cache entry becomes readable; waiting for the full response is unnecessary. Then fire the remaining N-1 requests, and they read the cache entry that the first request just wrote.